**Q: Our research pipeline runs on Claude Fable 5.1. A newer version should be better at everything, so can I swap in 5.2 without testing?**

Test it first, because research is a case where the newer version traded score for cost. On the 44 DeepResearch Bench II tasks that Anthropic scored for every model, Claude Fable 5.2 cost 20% to 61% less than Claude Fable 5.1 at each effort level, and it scored 4.7 to 7.0 points lower.

Before switching, check Fable 5.2's data retention requirements and work through its migration guide, since changing only the model ID can cause errors. Then sweep the effort levels on your own research tasks and compare score and cost per completed task against what Fable 5.1 gives you today.